The research summary template of the clinical-trial-protocol skill, in Anthropic's anthropics/healthcare GitHub repository, defines the markdown document produced by Research Only mode. It has seven headings under a title:

```markdown
# Clinical Research Summary: [Intervention Name]
## Intervention Overview
## Similar Clinical Trials
## FDA Regulatory Pathway
## FDA Guidance Documents
## Study Design Recommendations
## Key Insights and Recommendations
## Next Steps
```

The Intervention Overview records four fields about the device or drug: type, indication, description and mechanism of action.